At a customer support firm, Leila rewrites the guidance that Claude Tag follows for her team. A colleague who began working with Claude before the change says it still seems to be going by the old wording, and asks whether the edit failed.

The timing explains it. The guidance is the `instructions` field of a Bundle, a Claude Tag configuration, and Leila changed it with Update Bundle in Anthropic's beta organization API:

```
POST /v1/organizations/claude_tag/bundles/{bundle_id}
```

Sessions that start after the change use the new instructions, while sessions already running keep the ones they started with. Her colleague's session began before the update, so it holds the earlier text. To see the new instructions in use, they need a session that starts after the change.